Mei operates a property-management business with an agent that runs on a schedule. She wants to know how recent runs were graded and when the next one fires, using current data rather than whatever her local files last recorded.

The `wrap-up` skill in anthropics/launch-your-agent fetches that data when `my-agent/.env` holds an API key. It has Claude `source` the file and refresh live Claude Managed Agents state through the API. For each session, Claude gets `status` and `outcome_evaluations[]`. For the deployment, the primitive that puts the agent on a schedule, it gets `status` and `schedule.upcoming_runs_at`. It also pulls the latest `usage`.

The skill is specific about tooling: responses are parsed with python using `strict=False`, never with jq. Request shapes come from `../launch-your-agent/references/cma-api.md`. Without the key, Mei gets a describe-only wrap-up.